For a handover note at a museum, a developer is sketching what the collection-search software tells Anthropic at the moment it dials out. She has been guessing from the configuration files.

The software is the tunnel client of an MCP tunnel in Claude Enterprise, which makes the outbound connection that carries requests to the museum's proxy. On connecting, it sends Anthropic this data:

* The tunnel ID
* The names given to the routes, such as `docs`
* The version of the tunnel client and the version of the proxy
* The chart version, for a deployment made with Helm

A route is what the proxy forwards a decrypted request along to an MCP server. The museum runs on Docker Compose, so the chart version doesn't apply and her note needs only the first three items.